# Field names for resumable batches in Go, C#, Java and PHP

Developers who use Resumable Messages (beta) with the Claude API's Message Batches API meet several fields whose spelling depends on the SDK language. Resumable Messages lets a request pause partway through Claude's turn and continue later from a token.

| API name | Go and C# | Java and PHP | Role in a batch |
| --- | --- | --- | --- |
| `stop_details` | `StopDetails` | `stopDetails` | Where to look for a pause |
| `resumption` | `Resumption` | `resumption` | Present with `type` `available` when paused |
| `token` | `Token` | `token` | The resumption token |
| `content` | `Content` | `content` | Earlier output to send back |
| `server_timeout_minutes` | `ServerTimeoutMinutes` | `serverTimeoutMinutes` | Not allowed |
| `fallbacks` | `Fallbacks` | `fallbacks` | Keeps a turn from moving to a batch |
| `speed` | `Speed` | `speed` | Keeps a turn from moving to a batch |

**Setup.** In any language, call the SDK's beta batch methods. Each batch is created with the `resumption-2026-10-08` beta header, and each request that may need resuming has `"resumption": {"type": "enabled"}` in its `params`.

**Reading.** A Go program checks `StopDetails` on the message of each `succeeded` result once the batch is over, and keeps `Token` when `Resumption` has the type `available`.

**Writing.** The follow-up request closes with a single `assistant` message that gathers the `Content` blocks of all the turn's responses. That message is omitted when no block has been completed.

**Restrictions.** The server timeout can't be set on a batch request. At the default timeout the request might go on running, and a pause there is resumed in the usual way. A turn belongs on the endpoint where it paused: crossing between a batch and `/v1/messages` might fail with `resumption_token_unusable`.